Prepare the terminal before you restart self-hosted Claude Managed Agents on Docker Compose. Proxy variables and anything beginning with `ANTHROPIC_`, `CMA_` or `SSL_CERT_` must be unset, and the `-f` options or `COMPOSE_FILE` value must match the ones that brought the stack up. The restart command itself is `docker compose up -d --force-recreate cma-server`. Afterward, look for `healthy` in the output of `docker compose ps cma-server`. For any other result, read the logs:

```bash
docker compose logs migrate cma-server
```